Luis built an add-on that draws test counts in Claude Code's interface. After an edit his display is gone, although his code raises no error and finishes quickly.

The likely cause is the tree his mod's `ui.render` hook returns. In Claude Code, a `ui.render` hook whose tree doesn't validate counts as a hook that returned a result of the wrong shape, and that is a failure just as throwing or timing out is.

The ordinary failure rules then apply, and the session keeps going. With no `.catch` handler attached, a hook that failed before calling `next` (the next handler in the chain) is skipped and the next handler runs in its place. If it failed after `next` resolved, that result stands. One line names the mod, the event, and the reason, and where Luis reads it depends on the session.